Sometimes a Python script must apply an edit regardless of which version the agent has reached. In the Claude Managed Agents beta, that takes the agent's ID followed by the changed field, with no version argument:

```python
unconditional_agent = client.beta.agents.update(
    agent.id,
    description="Writes and reviews code.",
)

print(f"New version: {unconditional_agent.version}")
```

Adding `version=agent.version` to the arguments would turn this into a conditional request that succeeds only if the agent hasn't moved past that version. Both forms use one Python SDK method, `client.beta.agents.update()`, and its result reports the new number in its `version` attribute.